**I remember the session stream being the place where everything shows up. With `event_deltas[]` set on it, where are my subagents' tokens?**

They are on the subagents' own streams. In a Claude Managed Agents (beta) multiagent session, the session-level stream is the primary thread, and it gives only a condensed view of subagent activity: status transitions and cross-thread messages. Live text previews are thread-scoped, so `event_deltas[]` on the session stream previews the primary thread alone. A child's previews are never cross-posted there, whatever parameters you pass.

To watch a subagent live, open its thread stream with the opt-in:

```
GET /v1/sessions/{sid}/threads/{tid}/stream?event_deltas%5B%5D=agent.message
```

Even there, previews cover plain assistant text only, and the reply to the coordinator is excluded.